Section 9.4, Statistical Analyses, of the NIH/FDA protocol template used by Anthropic's clinical-trial-protocol skill has nine subsections. It starts with 9.4.1 General Approach and 9.4.2 Analysis of the Primary Efficacy Endpoint(s). Next come 9.4.3 for secondary endpoints, 9.4.4 Safety Analyses, 9.4.5 Baseline Descriptive Statistics, 9.4.6 Planned Interim Analyses, 9.4.7 Sub-Group Analyses, 9.4.8 for tabulating individual participant data, and 9.4.9 Exploratory Analyses.